Every few weeks, a construction-estimating product signs a contractor that brings its own bucket, and an engineer builds that contractor's workspace by hand. The team wants one automated call that does the job.

On Claude Platform, the Admin API's create-workspace request can produce a workspace with Enterprise Frontier Safeguards (EFS) that is linked to one customer. It needs a credential that can attach storage, which is separate from the one used for onboarding calls. Three things are set:

| Field | Value |
| --- | --- |
| `user_profile_id` | The contractor's user profile ID |
| `safeguards_storage` and `transcripts_storage` | The registered contractor bucket, in both |
| `external_key_id` | The contractor's key, only if one was registered |

The customer link and any key attachment are permanent. During the EFS beta, the team should talk to its Anthropic account team before attaching a customer's bucket or registering a key.